A municipal parking app's agent calls a permit system that authenticates by reading a token from a field in the posted payload. The developer stored the token for the agent and now needs a say over which part of each outgoing call it is written into.

That control is `injection_location`, which Claude Managed Agents vaults gained on June 30, 2026 as a setting on environment variable credentials. It selected where the credential's value was substituted: the agent's outbound request headers, the request body, or both. The substitution took place at egress, meaning as the request left on its way to the outside service.

For the permit system, the developer sets `injection_location` on that credential so the value goes into the body. A service that reads its key from a header would use the headers option, and one that checks both places would use both.